**Hi! I have a list of user IDs and want a brand-new Claude Enterprise group containing all of them. Can I pass the members when I create it?**

Creation gives you an empty group, so it takes two steps in the Admin API: create, then add each person using the new group's ID. In Anthropic's Python SDK:

```python
client = anthropic.Anthropic()

user_ids = ["user_01AbCdEfGhIjKlMnOpQrSt"]

group = client.beta.organization.rbac_groups.create(name="Engineering")

for user_id in user_ids:
    client.beta.organization.rbac_groups.members.add(group.id, user_id=user_id)
```

Both calls require an Enterprise Admin API key with the `write:rbac_groups` scope. Check your list first: each user must already be a member of one of your enterprise's organizations, otherwise that add returns 404. A duplicated ID will also trip the loop, since adding someone who is already in the group returns 400.